The configure command of Anthropic's hookify plugin, which toggles rules interactively, gives Claude instructions for cases where no toggle goes through. If the user selects no rules in the prompt, Claude reports that no changes were made. If reading or writing a rule file fails, Claude tells the user the specific error and suggests editing the file manually as a fallback.